It is a technical lead's third handoff meeting this month, and again she is explaining from memory why the team made choices that nobody wrote down. Tribe AI, which builds AI products for large enterprises, hit this problem as it scaled. CTO Pooja Brown said in Anthropic's case study that the challenge was getting the right context to the right person without more meetings, handoffs or reliance on someone's head. Tribe built a shared knowledge system that she called essentially a "Git-based brain." As engineers make decisions, Tribe records them. Someone joining a project plugs into that record and gets the context. By day three, Brown said, new engineers know exactly what they need to be doing.